The owner of a landscaping firm is about to read his first growth report and worries that some of its standards were set without knowing his trade. The growth-pulse skill in Anthropic's small-business plugin has a rule for this. Its thresholds file, which holds the green, yellow and red status cutoffs, can mark a cutoff "confirm with owner." Any threshold still carrying that mark should produce a one-line note at the top of the first pulse, the report the skill produces. The purpose of the note is to let the owner know the value needs correcting.

Win rate is one such threshold: green is set at 20% or higher, marked "confirm with owner" because it varies enormously by industry. The landscaper should see it noted at the top of his first pulse and can give the figure that fits his targets.